Archived and active are two states to distinguish when a scheduled deployment in self-hosted Claude Managed Agents no longer starts sessions. Begin by checking its runs for an error. Archived means that the server archived the scheduled deployment because its agent was archived, and the fix is to create a new scheduled deployment with an active agent. Active means that the schedule is still going, yet each run will fail until you correct the error reported in the runs.